**Q: I just turned up in the new look of the Claude Code VS Code extension. Can I search the chat now, and what else came with that update?**

Press Ctrl+F (Cmd+F on macOS) to use Find in the chat. Claude Code 2.1.339 (December 7, 2026) added it to the new look, along with these:

- **Suggested tasks:** Claude can suggest a follow-up, and one click starts it in a new session.
- **Session renaming:** Claude can rename its session when you ask or when the topic has clearly changed.
- **Forms:** you can answer MCP (Model Context Protocol) servers that ask for your input.

Each of these was added specifically to the new look.